A team lead asks her agent to send a weekly recap to her staff, and the draft gets stopped because it contains sensitive information. She wants to know what happens next.

When Claude Duet is blocked by its sensitive-information checks, either because the content should never be shared or because it needs her consent, it can decide to rewrite the message without that information and share the new version with her for approval.

Anthropic doesn't claim the checks are perfect. It says these safeguards will occasionally miss something or flag a harmless message, which is why they work alongside the approval mechanisms designed to keep the user in control of what Claude Duet sends. Anthropic expects to keep iterating on the classifier as it learns more about how people use Claude Duet.